**Q: Some of my listings have empty attribute fields. Under the catalog-listings skill in Anthropic's commerce-agents repo, can the agent fill in whatever is typical for that kind of product?**

It is told not to. The skill allows Claude two origins for an attribute value: the listing record and what the operator said in the current conversation. A value that is merely likely for the product type is, in the skill's word, "a fabrication." When a value is unknown, Claude is to leave the field blank or ask, using one line per open field, and to propose the rest of the fix without waiting. A gap can be filled when the value already appears elsewhere in the record: a description that states the size supplies the size attribute.